`requestAnimationFrame` is what the Zoom plugin recommends for animations in Layers API immersive mode. The advice is the first of the performance tips in the plugin's immersive-mode example, found in anthropics/knowledge-work-plugins under partner-built/zoom-plugin. Immersive mode belongs to the Zoom Apps SDK and lets an app replace the standard gallery view with a custom layout of participant video feeds, background images and web content.